**Side effects of setting `sensitivityLabels`**

`sensitivityLabels`, the list of Microsoft Purview sensitivity labels that the local Microsoft 365 connector in Claude Desktop blocks, changes more than access to labeled items. Once a list is set, the connector blocks every OneNote, Loop, and Whiteboard item. It also blocks any item that it checks but whose label it can't read, such as a password-encrypted file. Results of a file search or a whole-mailbox search no longer show text excerpts.